**Hi! Prototype's on the Messages API via Claude Platform on AWS, and we may switch to Managed Agents later. Will the same models still think after each tool result?**

Mostly yes. On Claude Platform on AWS, interleaved thinking (Claude reasoning between tool calls) is available on one shared set of models in both APIs: Claude Fable 5.2, 5.1 and 5; Claude Opus 5.6, 5.5, 5, 4.8, 4.7 and 4.6; Claude Sonnet 5.6, 5.5, 5 and 4.6; and Claude Haiku 5.5. No Mythos model is listed for this platform.

The gap is Claude Opus 4.5 and Claude Haiku 4.5. They have the feature in beta on the Messages API, only with the deprecated extended thinking, and they aren't listed for Managed Agents.